Sam handles software setup at a mid-sized accounting firm. A manager asks him to get the team viewing client card spend and bills from Ramp inside Claude by Monday, and he wants a checklist of what must be in place first.

The tool for this is NumbersGame Ramp, a read-only plugin on the Claude marketplace that shows each client's Ramp business next to its QuickBooks Online or Xero books. It has two requirements:

1. A Numbers Game account with the Ramp integration switched on.
2. A Ramp business connected to a company.

An account alone is not enough while the integration is off or no business is connected. Sam should also plan for client involvement, because each client's Ramp admin approves read-only access on Ramp's own consent screen.